**Keeping agent and environment definitions in version control**

A team setting up Claude Managed Agents (beta) could create its agents and environments by calling the REST endpoints directly, or by using an SDK that calls those endpoints. For most users the advised approach is different: write each agent and environment as a file, keep the files under version control, and sync them from the command line. The CLI still drives the same underlying API when it syncs. The command that performs the sync is `ant apply`.